An identifier such as `activity_01Kp5RvNd8Wc3TgMy6BxQf4Z` comes from the `id` field of an Anthropic Compliance API Security posture activity, and its place in an Open Cybersecurity Schema Framework (OCSF) event depends on the schema version. OCSF 1.7.0 keeps an originating system's identifier in `metadata.original_event_uid` and uses `metadata.uid` for the OCSF event's own identifier. Under OCSF 1.6.0, the version that Anthropic's mapping targets, you copy the `id` as is into `metadata.uid`.